**I've never used a coding agent before. If Claude Code writes the code, what exactly is left for me to do?**

Anthropic's Claude Code product page casts you as the architect and orchestrator: you set the direction, and Claude Code does the work. In practice you describe what you want, and Claude Code plans, writes code, runs tests, and opens pull requests. It can work on several tasks at once. When it reaches a decision that you need to make before it can keep going, it can surface that decision to you. Your part is to state the goal and answer those questions.